**Where to find the setup behind a published Claude benchmark number**

Comparing a home-built evaluation with Anthropic's reported results takes two pieces of information: the published score and the configuration that produced it. Harness configuration is a common reason that third-party agentic search evaluations come in lower, so the second piece matters as much as the first. Published agentic-search scores across Claude models, together with the settings behind each benchmark number, are recorded in the per-model Claude model cards.